**Running Claude Opus 5.5 in fast mode through Microsoft Foundry**

Getting fast mode for Claude Opus 5.5 on a self-hosted Claude Managed Agents server with the `foundry` provider is a matter of model choice, and agents omit `speed` (`Speed` in C# and Go). Three places need the same ID:

1. Microsoft Foundry needs a deployment of the `claude-opus-5-5-fast` model with that name.
2. The settings file needs this YAML entry, and the change must be applied:

   ```yaml
   models:
     settings:
       claude-opus-5-5-fast: {}
   ```

3. Every agent that should run fast needs `claude-opus-5-5-fast` as its model.